Work that needed weeks of developer time now fits into a single afternoon, and AllFly rebuilt its whole application in days: both claims come from Amjad Masad, Replit's CEO and co-founder, as quoted in Anthropic's customer case study. He was speaking about Replit's platform and its Claude-powered Agent 4, which companies including Zillow and Duolingo deploy so that their teams can ship internal tools.